Source types in the Claude Tag API (beta, Claude Enterprise organizations only) say which level a setting's value comes from. There are six:

- `slack_channel`: the channel, with `slack_channel_id`
- `slack_workspace`: the workspace or settings stored on its Grid, with `slack_workspace_id`
- `slack_parent_channel`: a code channel's parent, with `slack_channel_id`
- `slack_grid_channel`: the same channel under another Grid workspace, with `slack`, holding Slack's own `workspace_id` and `channel_id`
- `slack_default`: the organization's Slack defaults, no ID field
- `default`: the built-in default, no ID field

An ID field, where one exists, is never `null`.